The finance tool at a meal-kit company builds a workspace dropdown from List Workspaces, then filters Claude cost by the selected entry. One workspace has spending but never shows in the dropdown, so the developer bolted on an "everything else" option.

The missing entry is the default workspace of the company's Claude Console organization. List Workspaces omits it unless the call passes `include_default=true`. Adding that parameter makes the special option unnecessary, because the default workspace has an ordinary `wrkspc_` ID like any other. In the Usage and Cost Analytics API (in beta, header `anthropic-beta: analytics-usage-cost-2026-08-24`), that ID is what the default workspace's rows carry in `workspace_id`, and the `workspace_ids[]` filter accepts it. The dropdown can then treat every workspace with the same code path.